**claude.ai content in the Compliance API**

The Compliance API gives access to chat, file, and project content from claude.ai. How long this content lasts is determined by the organization's retention policy, unless a user deletes it sooner. The policy is configured in claude.ai on the **Data and privacy** page, found under **Organization settings**, at `https://claude.ai/admin-settings/data-privacy-controls`.